**Reading a token total from the Claude API**

A developer who wants to know how many tokens a Claude request contains, counting messages, system prompt and tools together, reads the top-level `input_tokens` number. Someone who needs the size before context management took effect looks one level down, at `original_input_tokens` inside the `context_management` object, which may be `null` instead of an object. Both numbers arrive in the HTTP 200 body of the Claude API's beta token-counting endpoint, `POST /v1/messages/count_tokens`. One illustrative body is:

```json
{"context_management": {"original_input_tokens": 0}, "input_tokens": 2095}
```

In that sample the total is 2095 tokens.